**Our team shares one Claude Managed Agents agent definition that calls an MCP server. A colleague wants to put the server's login into that definition so everything lives in one place. Is that the intended design?**

No, Managed Agents splits an MCP connection across two objects. The agent, the persistent definition that you create once and reference by ID, declares only the server's name and URL, with no authentication. Credentials are stored in a vault, and the session attaches the vault or vaults that contain credentials for those MCP server URLs. In the Java SDK's beta namespace, the two halves look like this:

```java
// On AgentCreateParams.builder(): name and URL, no auth
.addMcpServer(BetaManagedAgentsUrlMcpServerParams.builder()
    .name("github")
    .url("https://api.githubcopilot.com/mcp/")
    .build())

// On SessionCreateParams.builder(): the vault with the credentials
.addVaultId(vault.id())
```